`EncryptAndDecryptThroughS3` is the statement that gives the verify, transcripts and review roles their use of the bucket's KMS key, `RetentionKey`, in the CloudFormation template for a customer-held Amazon S3 bucket under Claude Platform's Enterprise Frontier Safeguards (EFS). It allows `kms:GenerateDataKey` and `kms:Decrypt`, and only when the call comes through S3 in the stack's region:

```yaml
- Sid: EncryptAndDecryptThroughS3
  Effect: Allow
  Action: ["kms:GenerateDataKey", "kms:Decrypt"]
  Resource: {"Fn::GetAtt": [RetentionKey, Arn]}
  Condition:
    StringEquals:
      kms:ViaService: {"Fn::Sub": "s3.${AWS::Region}.${AWS::URLSuffix}"}
```